**Q: I built my MCP App's UI into `dist/mcp-app.html`. How does that file actually reach the host?**

Your TypeScript server serves it with `registerAppResource`, whose handler provides the bundled HTML when the host requests the UI resource. In this code, `server` is your `McpServer` and `resourceUri` is the app's `ui://` URI:

```typescript
import {
  registerAppResource,
  RESOURCE_MIME_TYPE,
} from "@modelcontextprotocol/ext-apps/server";
import fs from "node:fs/promises";
import path from "node:path";

registerAppResource(
  server,
  resourceUri,
  resourceUri,
  { mimeType: RESOURCE_MIME_TYPE },
  async () => {
    const html = await fs.readFile(
      path.join(import.meta.dirname, "dist", "mcp-app.html"),
      "utf-8",
    );
    return {
      contents: [
        { uri: resourceUri, mimeType: RESOURCE_MIME_TYPE, text: html },
      ],
    };
  },
);
```

The async handler reads the file as utf-8. It returns a `contents` array whose entry has the URI, the `RESOURCE_MIME_TYPE` constant and the HTML in `text`. Note that `resourceUri` is passed twice, as the second and third arguments.